Anthropic's Deepgram case study reports several productivity results from the company's use of Claude. Deepgram's most productive engineering team ran roughly 95% Claude-written code. The company documented 3–5x gains on team projects, and individual engineers reported more than 2x on routine work. Deepgram also replaced roughly 80% of its legacy research stack with a new agent-native environment.